A smoke case is a single eval case run before the first round of hill-climbing, the loop in the `/claude-api hillclimb` workflow that changes a Claude-powered app and re-runs a fixed eval. It has one question to settle: which model actually served the request? The answer is read from the `model` value in the API response. The app's config cannot supply it, because silent server-side substitution of the model would go unnoticed there and would invalidate every comparison that the climb makes.